Compilation of a JSON output schema in Claude structured outputs takes place before Claude runs. For a large schema, this step can add latency to the request. The Claude API compiles after any change to the schema, and a change as small as rewording a `description` counts. An unchanged schema is not exempt either, since compilation can happen again with the same schema. Developers should not assume that the cost is paid only on the first request.